Minutes after a spreadsheet landed in a SharePoint library that marks new files automatically, a records coordinator watched Claude summarize it. She had expected a refusal, since that marking is on her company's list of things Claude shouldn't open.

Sensitivity label blocking, in beta for Claude Enterprise plans, compares the organization's list with the Microsoft Purview label that Microsoft reports, or with the label stored in the document or email attachment. Content that is unlabeled, mislabeled, or whose label Microsoft hasn't recorded yet may not be blocked.

Timing is a likely cause here. Microsoft records newly applied labels on its own schedule, including labels from auto-labeling policies and library defaults, and Claude can read the content until that happens. She can wait a few minutes after labeling and test again. Label blocking shouldn't replace the organization's own access controls.